The README of the Code Review Plugin, part of Anthropic's claude-plugins-official repository, offers tips for getting good results from its automated pull request (PR) reviews. It says to write specific CLAUDE.md files, the guideline files in a repository, because clear guidelines give better reviews. It says to include context in PRs, which helps the review agents understand intent. It also advises iterating on the guidelines by updating CLAUDE.md based on patterns, and setting the review up to run automatically as part of the PR workflow.